Where should an agent's sandbox run? Claude Managed Agents (beta) offers two answers. A team that wants the sandboxes on its own infrastructure uses self-hosted sandboxes. A team that wants cloud sandboxes for its sessions creates an environment, the resource that holds the sandbox configuration, and gives it `type: cloud`.